A script that needs to save a Claude Code plugin's options starts by writing them to a file as JSON, with option keys mapped to single-line string values. For example, `values.json` could hold:

```json
{"api_url": "https://example.com"}
```

Only the options you want to change need to be present, since omitted ones retain what was saved before. The script then feeds the file to `claude plugin configure` with the `--values-stdin` flag, which needs Claude Code v2.1.285 or later:

```bash
claude plugin configure formatter@my-marketplace --values-stdin < values.json
```